Carrying a multi-step process in AppFolio "from prompt to completion" is something Claude can do when it talks agent-to-agent with Realm-X, according to a connector listing in the Claude marketplace. The listing presents this as going beyond API access alone. The connector that provides the agent-to-agent link is AppFolio Realm-X.